Next year's patent planning has landed on the in-house counsel of an agricultural drone company. He knows what the company already holds, but he needs to weigh that against what competitors have been doing in certain countries over a certain period before proposing where to seek protection.

For planning patent protection for a project or company, the Patsnap IP Plugin for Claude, made by Patsnap, offers the ip-portfolio-analysis skill. It combines the user's own patent coverage with competitor activity across set dates and countries, and from that it makes recommendations such as technical directions and patent groups.

In his case, the company's existing patents are the coverage side, and the dates and countries mark out which competitor activity counts. The skill also works at a smaller scale, so he could use it for one drone project instead of the whole company.